Some Claude Enterprise deployments include a regulated group whose spend has to be overseen separately from everyone else's. The organization-wide review schedule alone does not meet that need, whatever its frequency. The recommended arrangement is to give such a group a dedicated spend review, with owners of its own, layered over the cadence that the wider organization already follows.